Replies from a logistics route-planning bot are only a few sentences long, yet output tokens look like a large share of its Claude API costs. The developer has been guessing at the hidden part by comparing visible text length against token totals in a spreadsheet.

A field on the response can replace that workaround. Where a Claude API response carries it, `usage.output_tokens_details.thinking_tokens` meters thinking spend directly, that is, the tokens the model uses on thinking rather than on the visible reply. The developer logs `response.usage` per request and reads this field across a representative day of traffic.

The check is worthwhile even if the code never sets `thinking` or `effort`, because a model default that runs thinking is a hidden output-token line item. Such defaults differ by model and change across releases. The field's presence should be checked on the app's actual responses.